**Anatomy of a credential URL in Claude Managed Agents**

One path shows how the beta Managed Agents API organizes secrets:

```
/v1/vaults/{vault_id}/credentials/{credential_id}
```

The left half, `/v1/vaults/{vault_id}`, identifies a vault. This is the outer level, the container that a developer attaches to sessions. The right half, `/credentials/{credential_id}`, picks out one credential, which is a single secret inside that vault.

The credential at the end of the path is one of three kinds: an MCP OAuth credential, an MCP static bearer token, or an `environment_variable` credential. All three are addressed with the same URL pattern.

Where the path stops decides which level a request acts on, and the method decides what it does there.

| Request | Operation | Result |
| --- | --- | --- |
| `GET /v1/vaults/{vault_id}` | GetVault | Gets the vault's details |
| `POST /v1/vaults/{vault_id}` | UpdateVault | Updates the vault |
| `GET /v1/vaults/{vault_id}/credentials/{credential_id}` | GetCredential | Gets the credential's metadata |
| `POST /v1/vaults/{vault_id}/credentials/{credential_id}` | UpdateCredential | Updates the credential |

Suppose a vault holds a static bearer token that needs changing. The request targets the full path with `POST`, because the thing being changed is the credential. Sending `POST` to the shorter path that ends at `{vault_id}` would call UpdateVault instead. The same distinction applies to reads: the short path describes the container, and the long path yields metadata about one secret in it.